For a contract-review product, a developer uploads PDF files to the Claude API and wants to highlight each signature line. His conversion math places highlights correctly on PNG scans, yet he cannot make it work for the PDFs.

Mapping Claude's coordinates back to an original starts from the pixel width and height of the uploaded image, because those determine the size Claude resized it to. A PDF upload gives him no such numbers. Its pages are rasterized, meaning turned into images, on the server at dimensions he does not control. The rescaling approach therefore does not apply to PDF uploads.

To get usable positions, he rasterizes the pages himself, resizes each image to fit the model's limits before uploading, and asks for pixel coordinates. The returned values then apply directly to the images he sent.